"Every minute a doctor can't find blood a life is at risk." That sentence framed a session at Code with Claude about going from noticing a crisis to shipping a mobile app in response to it. According to the session's description, the speaker would tell how he made that journey. The speaker was Sumeet Doshi, and the app he shipped was HaemoLink.